A hobbyist named Teo has built a small server that shares his recipe files with an AI application over the Model Context Protocol (MCP). When a client asks for a recipe that was deleted, his code answers with an error number he made up, and clients have no idea what it means.

SEP-2164, a Final MCP proposal created on 2026-01-28, settles which number to send. When the requested resource does not exist, the server MUST return a JSON-RPC error whose code is `-32602`, the code JSON-RPC calls Invalid Params. A resource here is an item the client requests by its URI, such as one of Teo's files. He replaces his invented number with `-32602` in the branch that handles missing recipes. Because a Final SEP records the design as it was accepted, he also confirms the rule against the current MCP specification.